**Q: Superiority vs non-inferiority in the clinical-trial-protocol skill: what's the difference, and which do I get if I don't pick?**

As the skill in Anthropic's anthropics/healthcare repository defines them, a superiority design sets out to show that the intervention is better than control. A non-inferiority design has a different goal: showing that the intervention is not worse than control. Superiority is what the sample size calculation uses by default. In the prompts Claude is given for both continuous and binary endpoints, the choice appears as `superiority/noninferiority, default: superiority`.